**Allow for your organization**, found in the **Data and privacy** settings in claude.ai, controls whether a Claude Enterprise organization can use Inference hooks at all. Switching it off stops every check and makes the Inference hooks settings unavailable until it is on again. Re-enabling it clears a tripped circuit breaker and forces **Enforce verdicts** off, so inspection by the AI security server resumes only after enforcement is turned on separately.